**Q: My understanding is that the EU-US DPF has been in force since 2023 but isn't entirely safe to lean on. Does the privacy-legal plugin's watch list agree?**

It does. The Privacy Currency Watch, a reference file in the privacy-legal plugin of Anthropic's claude-for-legal repository, lists the EU-US DPF (Data Privacy Framework) among its cross-border transfer entries and says it has been in force since July 2023. The same entry states that the framework is subject to Schrems III litigation and instructs: "verify it's still valid before relying." That status reflects the file's last verification on 2026-05-10, so the framework's continued validity needs to be checked at the time of use.